The safety coordinator at a stamping plant wants the first thing anyone reads each morning to be which machines must not be started, even when the overnight maintenance file failed to arrive.

The morning-plant-pulse skill in Anthropic's Claude for Manufacturing plugin does this through the `lockout` key of `pulse_model.json`. It holds `assets` and `down`, the machines to lock out, and `always`, the standing lockout line. It also holds `cannot_tell`, which covers her missing file: it applies when a downtime or maintenance export is missing, unreadable, empty or may not be last night's. This block leads the page and the reply on every run, in the words of the `safety:` lines the engine prints.

The lockout list reads every downtime, maintenance and output file. The figures use just one file per kind of export, and for maintenance that is the newest.